Farid teaches an evening course on building MCP servers. He rehearsed the sign-in demonstration at home, so his laptop already holds a saved login, and he wants it gone before class so students see the process from the start.

The MCP Inspector persists OAuth tokens after a completed login and shares them on disk among its clients, so a login done once is usable everywhere. That is why the rehearsal left something behind. From the `mcpdo` command line, stored state is cleared with this command:

```bash
mcpdo auth/clear
```

Its companion, `mcpdo auth/show <url>`, prints the decoded access-token claims for a server and never the token. Farid can use it to see what the saved login holds before he runs `mcpdo auth/clear`.